Late on a Friday, an on-call engineer sees a Windows app with embedded Zoom meetings rejected with a 401 and complaints about the signature. He needs to know where to look first.

The fast decision tree in the Zoom plugin's Meeting SDK Windows runbook, part of Anthropic's knowledge-work-plugins repository, maps 401 or signature errors to three likely causes: backend signature claims, time skew, or an app credentials mismatch. The Meeting SDK signature/JWT is generated on the backend, so he starts there. He inspects the claims that the backend puts into the signature, checks the clocks involved for time skew, and confirms that the Client ID and Secret in use match the Meeting SDK app that the Windows client belongs to.